Two effects show up together in some workspaces on Legacy ZDR. Requests are handled under Claude's standard cyber safeguards, and the Claude Mythos models that accompany the Cyber Verification Program can't be used. Both apply when the organization lacks an authorization from Anthropic that covers the program. The authorization in question permits Claude Fable or Claude Mythos models under Legacy ZDR and goes by the name data retention exemption.